Lena builds a tool that sorts incoming invoices into categories. She notices that she is paying for the model's reasoning on a fairly simple job and goes looking for an off switch.

Depending on the model, there may be none. On some Claude models, thinking (the tokens a model spends reasoning through a problem) cannot be turned off at all. On those models the Claude API's `effort` parameter is the main control over reasoning spend. It scales how many thinking and tool-use tokens the model uses, without changing which model runs, so a lower setting cuts output tokens and turns.

Lena checks which `effort` levels her model supports, since the range differs by model. She then sets the level explicitly, lowers it a step at a time, and confirms with her test invoices that the sorting still meets her quality bar.